Code moving from Claude Fable 5.1 can break if it revises a conversation's past. Changing an old message invalidates thinking blocks that appear later, and so does altering the `tools` or the `system` prompt, because all three come before those blocks. On Claude Fable 5.2 and Claude Mythos 5.2, such a request receives a 400 error from the Claude API. The mechanism responsible is called the prefix check, and its reach extends to every earlier message, not only the most recent one.